**Q: Kill switch for every Claude Desktop extension in our org? We're on Team.**

The control you're describing is Block all, and it's available only on Claude Enterprise plans, in beta. It makes desktop extensions (local MCP servers installed in Claude Desktop) stop working for accounts in the organization, including extensions on the allowlist. An Owner sets it, or a member whose custom role has **Owner access**. It needs Claude Desktop 4.29.0 or later.

On a Team plan, an Owner can turn on the allowlist to limit members to approved extensions. To turn extensions off on a particular computer, an IT administrator sets a device key, because the allowlist alone shouldn't be relied on to control what runs there.